The Conquest MCP Server listing in the Claude marketplace makes a claim about outcomes as well as features. After describing how a user can pull up a client's plan, check goal progress and explore strategies from Strategic Advice Manager® (SAM) in Claude, it states: "The result is faster meeting prep, more robust plans, and deeper client conversations." These three results are the listing's own claim.